How do you get fallback behavior when Claude is called through Amazon Bedrock's `bedrock-mantle` endpoint? Use the client-side fallback pattern. You cannot ask the server to do it there, since Claude in Amazon Bedrock does not offer server-side fallback. In practice, the feature to leave out of Messages API requests sent to `bedrock-mantle` is the `fallbacks` parameter.